Teammates in Claude Code agent teams keep two groups of tools in addition to what the subagent tool filters leave in place. The task tools are `TaskCreate`, `TaskGet`, `TaskList`, and `TaskUpdate`. The cron tools are `CronCreate`, `CronDelete`, and `CronList`. None of these seven appears on the list of built-in tools that an ordinary background subagent keeps.